**How big is the PDF.net plugin's toolset in Claude, and which tools actually make or transform a PDF?**

The PDF.net plugin for Claude provides 20 tools. Those that create or transform PDFs include `generate_pdf_document`, `merge_pdf_documents`, `split_pdf_document`, `compress_pdf_document`, `convert_pdf_document` and `copy_pdf_document`. Most of these names match features described in the plugin's marketplace listing: generating a PDF from a prompt, merging up to 20 PDFs, splitting by page range, compressing, and converting to Word, Excel or PowerPoint. Note that `merge_pdf_documents` is plural, while the other five names end in the singular `document`.